Halfway through a long funding proposal, a grant-writing tool's agent hits the spending limit set for that run. The developer's first idea is to send "please continue" every minute. His teammate wants to mark the run dead and start over. Neither plan matches how Claude Managed Agents works.

The session, meaning one run of the agent, emits `session.status_idle` with a `stop_reason` of `budget_reached`. That stop reason is not terminal, so the session can still be resumed. Only changing the budget or removing it does that, and further messages will not.

The client's event loop should still break at this point, as it does for every idle event whose `stop_reason` is not `requires_action`. After leaving the loop, the tool can check the stop reason, label the proposal as paused for budget, and ask the writer whether to raise the limit.